`SkillVersion` is the object that the Claude API's Get Skill Version endpoint (`GET /v1/skills/{skill_id}/versions/{version}`) returns. The example 200 response holds six fields: `id`, a `created_at` timestamp, `description`, `name`, `skill_id`, and `type`, whose value is "skill_version". The full example body follows.

```json
{
  "id": "id",
  "created_at": "2024-10-30T23:58:27.427722Z",
  "description": "description",
  "name": "name",
  "skill_id": "skill_01JAbcdefghijklmnopqrstuvw",
  "type": "skill_version"
}
```